automation-dropoff, part of the Beehiiv plugin in the Claude marketplace, looks at a beehiiv automation such as a welcome series. It finds the points where subscribers disengage or leave, and it explains why. The plugin's listing says to use it when someone asks how their welcome sequence or an automation is performing. The result therefore has two parts: where the drop-off happens and the reason for it.